`tool_use_id` ties a `tool_result` block to the request it answers. In programmatic tool calling on the Claude API, where Claude's code calls your tools from a code execution container (version `code_execution_20260120` or later), its value must equal the `id` of the programmatic `tool_use` block. The block goes in a `user` message that contains only `tool_result` blocks, and its `content`, such as a JSON-encoded string, is passed back to the running code.

```json
{
  "role": "user",
  "content": [
    {
      "type": "tool_result",
      "tool_use_id": "toolu_abc123",
      "content": "[{\"customer_id\": \"C1\", \"revenue\": 45000, \"orders\": 23}]"
    }
  ]
}
```